**Q: Our agent works only through its MCP server and has no reason to pull down web pages. What's the Go code to disable fetching?**

For Claude Managed Agents (beta), put an entry for web fetch in the agent toolset's `Configs` slice and set `Enabled` to false. `Configs` holds per-tool settings, and its element type is the union `anthropic.BetaManagedAgentsAgentToolConfigParamsUnion`. The variant you want is `OfWebFetch`:

```go
OfAgentToolset20260401: &anthropic.BetaManagedAgentsAgentToolset20260401Params{
    Configs: []anthropic.BetaManagedAgentsAgentToolConfigParamsUnion{
        {OfWebFetch: &anthropic.BetaManagedAgentsWebFetchToolConfigParams{
            Enabled: anthropic.Bool(false),
        }},
    },
},
```

The value is written with the helper `anthropic.Bool(false)`. This block forms one element of `Tools` in `anthropic.BetaAgentNewParams`, passed to `client.Beta.Agents.New`. Web search is a different tool with its own variant, `OfWebSearch`, so add a second entry if you want that one off as well.